Jonas wants to detach a retired project's workspace from a federation rule in his Claude Platform organization. He copied the pattern from the code that attached it, passing the rule's ID first and the workspace's ID second, and Python rejected the call.

The signature in the Anthropic Python SDK explains the failure: `client.organization.federation.rules.workspaces.remove(workspace_id, *, federation_rule_id)`. Here `workspace_id` is the first argument. The `*` makes `federation_rule_id` keyword-only, meaning it has to be passed by name. The sibling methods `list` and `add` are different, because they take `federation_rule_id` first.

```python
# client is the SDK client
result = client.organization.federation.rules.workspaces.remove(
    workspace_id,
    federation_rule_id=federation_rule_id,
)
```

This call sends DELETE /v1/organizations/federation_rules/{federation_rule_id}/workspaces/{workspace_id} and returns a `WorkspaceRemoveResponse`. The URL puts the rule before the workspace, while the Python signature puts the workspace first.